**Kolena: repeated document review as an Agent**

Kolena is a connector in the Claude marketplace, listed at claude.com/marketplace/plugins/kolena-connector under the tagline "Codify document workflows. Run them on everything. Act on what they find". Its purpose is to let a team take a document review that it performs over and over and turn that review into a Kolena Agent, working from inside Claude.

The three parts of the tagline match the three stages the listing describes. In the first stage, the user explains the review in natural language: the fields, the checks and the judgment calls. Kolena, according to its listing, codifies that description into an Agent. In the second stage, the Agent applies those same rules to every lease, invoice or filing that arrives afterwards, which takes the team beyond reading one file at a time. In the third stage, the user asks questions about what was found. The listing's example question is "which invoices weren't approved last week, and why," and it says the answer is the one the workflow exists to produce. That could be exceptions to chase, renewal dates, or figures that feed the user's model, and each is traced to the page it came from.

The connector provides 20 tools. Every tool name begins with the prefix `kolena_`, and together they cover agents, folders, prompts, uploads, runs, accounts, workspaces, billing and usage.